A lab manager at a university has shared workstations and does not want researchers to go through a browser login just so Claude Desktop can download its settings from the department's bootstrap server, the HTTPS endpoint that returns configuration as JSON.

Claude Desktop 1.32885.1 and later can authenticate that fetch with headers alone. The manager sets `bootstrapHeadersHelper`, in the MDM profile or local configuration file, to an executable that prints request headers, and leaves `bootstrapOidc` unset. With no OpenID Connect parameters configured, the app accepts the helper's headers as enough authentication and asks nobody to sign in for the bootstrap fetch.

One interaction needs care. When a per-user sign-in does run alongside the helper, the token from that sign-in takes the `Authorization` header, so the server receives the user's token there and not the helper's value.